Priya has written a small inventory server for the Model Context Protocol (MCP), the open standard for connecting AI applications to tools. Her team lead has not yet given her an Anthropic API key, and she assumes that she cannot test anything until it arrives.

She can start now with the Python client from the "Build an MCP client" tutorial, which requires Python 3.11 or higher and Python MCP SDK 2.4.0 or higher. Its `MCPClient` class holds three things: the server connection, the tool list and the conversation. The Anthropic client is created only when it is first needed, so the MCP connection works without a key.

```bash
uv run client.py uv --directory /path/to/server run server.py
```

With no `ANTHROPIC_API_KEY`, the client still connects and lists her server's tools. It then prints a reminder to set the key and exits without opening the chat.